A finished plan in the Claude Code VS Code extension, which Claude produces in the **Plan** permission mode before making changes, opens in the editor as a Markdown document. You give feedback by adding inline comments to that document. The approval prompt in the chat panel is where you then accept the plan or send your feedback. While you are still in plan mode, typing `/plan` in the prompt box reopens the plan.